**`max_list_cost`: spelling, unit and lower bound**

`max_list_cost` names the budget cap of a Claude Managed Agents (beta) session. Java and PHP write it `maxListCost`, and C# and Go write it `MaxListCost`. The amount is in cents, which makes "500" equal to $5. When the cap is replaced, the current cap is not the reference point: the new figure may be higher or lower than it. The requirement is that the figure be strictly greater than the session's consumed list cost.